**Q: I assume a first meeting with a brand new prospect gets light prep in the Common Room weekly brief, since we have no relationship yet. Correct?**

That assumption is mistaken. For a brand new prospect at a first meeting, the briefing guide of the Common Room plugin's weekly-prep-brief skill calls for full research on both the contact and the account. The guide gives its reason in the same line: "Full contact + account — first impressions matter". The lighter levels are assigned to other situations. Standard depth covers a routine call with a mid-market customer, and Minimal depth covers a quick check-in with a small account.